The Helix GenoSphere plugin for Claude offers gene-focused queries against the Helix GenoSphere™ research dataset of exome-sequenced participants. Users can query gene-level carrier counts and pathogenic variants, meaning disease-causing genetic variants. They can also determine target genes on curated panels, which are selected sets of genes. Its marketplace listing states that the responses are aggregated and statistically de-identified.